write-docs is the skill in the GitBook plugin for Claude that writes, authors, edits and formats GitBook documentation pages. It applies in Git-synced repos, in IDEs or in any text editor. The skill is intended for tasks that involve creating or editing a GitBook markdown page.